**Three agents, or one in twenty**

Three agents, or one in twenty, is when a failure shared across agents becomes a pattern for the fleet's size and gets mentioned in the transcript by the code-modernization plugin for Claude Code; a second mention comes if it spreads fivefold. The stated reasoning is that a cause common to many agents should go in the playbook rather than in each agent. Matching ignores paths, numbers and quoted values and merges per-command wordings of one cause, while malformed calls and bare exit codes do not qualify. The live pane's fleet view lists each shared failure with an example of the failing calls' target.